**Migration note: carrying cache diagnostics along when a Claude service moves**

A service that relies on cache diagnostics, the Messages API feature that reports where a request diverged from the previous one, should check four things before it changes platform or workspace.

**Destination.** The feature covers all models on the Messages API. It is offered on the Claude API and on Claude Models on Google Cloud (Anthropic managed). Managed Agents does not have it, so work moved there loses the `diagnostics` result.

**The new client must still send the object.** A stored fingerprint is what makes a comparison possible, and the API saves one only for requests that include `diagnostics`. Each fingerprint is keyed by the response `id`, belongs to one organization and workspace, and expires after a short period. If the rewritten client drops the object on one turn, the next turn has nothing to look up.

**Conversations that straddle the cutover.** A `previous_message_id` that came from a different organization or workspace yields `previous_message_not_found`. The way to verify a shared workspace depends on the platform:

| Platform | What to compare |
| --- | --- |
| Claude API | The `anthropic-workspace-id` response header on the two responses |
| Claude Models on Google Cloud (Anthropic managed) | The workspace ID in the two request URLs |

**Risk to traffic.** Diagnostics is best-effort and will not block or fail a request. When the information cannot be supplied, the response carries the type `unavailable`. One such case is a very long conversation whose only change lies deep in the message list, past the comparison horizon, which is the limit on how far the comparison can locate a change.